**Q: Which Managed Agents endpoint does each tool hit in the claude-quickstarts TypeScript MCP server?**

Eight of the nine tools in `managed-agents/mcp-server-typescript` (anthropics/claude-quickstarts) correspond 1:1 to Claude Managed Agents endpoints:

- `list_agents` and `get_agent` call `GET /v1/agents[/{id}]`.
- `create_session` calls `POST /v1/sessions`.
- `send_message` and `interrupt` both call `POST /v1/sessions/{id}/events`.
- `get_session` calls `GET /v1/sessions/{id}`.
- `list_events` calls `GET /v1/sessions/{id}/events`.
- `archive_session` calls `POST /v1/sessions/{id}/archive`.

The remaining tool, `wait_for_idle`, works differently: it streams `…/events/stream` until the session goes idle, then hands back the reply text and the reason that the turn stopped.